The MCP Infrastructure Working Group builds automation for the Model Context Protocol project, and one success criterion says that this automation has to go beyond initial setup. It should also support access changes, ownership transfers and cleanup. The criterion allows that some steps may still need manual action, and it requires those steps to be documented.